# Directory: Legal Tools and Partners That Connect with Claude

Claude for legal teams, Anthropic's offering for in-house departments and law firms, is meant to work with the systems that lawyers already have. The entries below record who is connecting what, and according to whom.

**iManage, NetDocuments, Ironclad and Bloomberg Law.** Anthropic names these four as examples of tools that legal teams already use and that Claude connects to.

**Docusign.** The company said that legal sits at the center of every agreement but that its work is too often disconnected from the rest of the business. With Anthropic, Docusign said, it is bringing its platform directly into Claude, so that legal and cross-functional stakeholders can create, review and move agreements forward using natural language.

**Everlaw.** Access to Everlaw's tool is offered through an MCP, a connection built on the open Model Context Protocol. Holland & Knight said that it was applying Claude's capabilities across many litigation workflows and that Everlaw allows it to bring the right evidence into that work.

**Harvey.** The Harvey for Claude Connector, by Harvey's account, brings the company's legal intelligence directly into Claude. Harvey also stated that Claude Opus 4.7 scored 90.9% on its BigLaw Bench, the highest result of any Claude model.

**Freshfields.** This relationship runs in the other direction, with Claude built into the firm's own tools. Freshfields said that Claude's capabilities have become an essential part of its proprietary AI-powered solutions. It also said that it is co-developing agentic workflows with Anthropic that can handle multi-step legal tasks end-to-end.